When an authenticated operator needs to start scheduled Zoom sessions from mobile, two steps are involved. The host ZAK is retrieved by the backend through Zoom APIs, and the React Native app uses the `startMeeting` call together with `zoomAccessToken`. This arrangement is what the partner-built Zoom plugin, in Anthropic's knowledge-work-plugins repository, names the "Mobile host operations app" among its React Native Meeting SDK scenarios.